"One wrong assumption early in a financial analysis breaks everything downstream," said Vinoo Ganesh, explaining why he ranks a model's handling of ambiguity above any benchmark score. His team had watched most models choose one meaning of a two-meaning term and continue, whereas Claude paused and left the decision to the analyst. That handling of uncertainty was the clearest difference the team saw among frontier models. Ganesh is CEO of Kepler, whose pipeline assigned ambiguity resolution to Opus 4.7, although Anthropic's April 2026 article leaves the benchmarked Claude version unnamed.